**Our Claude Managed Agents client has been stable in production for months. Turning on async tools is just one extra parameter, right?**

The request change is small, but the client needs a review first. Async tools, set at session creation in Claude Managed Agents (beta), let the agent keep working while tool calls run, and that breaks assumptions that a client written without them may hold. Check whether yours:

- runs whatever an idle event lists, or waits for a webhook to find calls
- expects a result right after its call's event
- treats every `user.custom_tool_result` as its own
- assumes that nothing runs at `requires_action`, or delays messages there
- reads refusals and failed turns only from `stop_reason`
- skips earlier events when it reconnects

Each of these behaviors needs to change for a session with async tools.